**`access_type`: required value for restricted organizations**

`access_type` must be `passthrough` on a user profile when Anthropic has limited your organization to billing customers. A user profile is your record for a customer in Linked billing, part of the Claude Platform OAuth beta, and under that limit a profile lacking the value can't be billed. Include the field in the create request for a new profile. For one that exists already, update its `access_type`.

```json
"access_type": "passthrough"
```